# Comparison: interrupting a Managed Agents session versus removing a tool

In a Claude Managed Agents session with async tools (set at creation, so that the agent continues while calls run), two operator actions make the server close calls early. A script here is something the agent starts that makes tool calls.

| | Send `user.interrupt` | Remove the tool from the primary thread's agent |
|---|---|---|
| Calls closed | The open calls of the ended scripts | A waiting call to that tool |
| Scripts | All end on the threads the interrupt reaches | The script that made the call continues |
| Result | Server-written error result | Server-written error result |
| Your later answer | Ignored | Ignored |
| Your code running a custom tool | Keeps running | Keeps running |

**Use the interrupt** when scripts should end, for example after a refusal or an error has stopped the agent and left its scripts open. Spotting that case takes two checks: read `session.error` events, and test `stop_details.type` for `refusal` on every idle, including one with `requires_action`. Only an idle reports a refusal, and none may come, so a `running` session that has gone silent can need a `user.message` or an interrupt.

**Use removal** when one tool's waiting call should fail and the script should carry on.

**Neither action guarantees that work stops.** In a cloud environment, a process that a `bash` call left in the background can outlive an interrupt. A self-hosted worker can still run a closed call, so the close doesn't prevent the action there. Your client has to do its part: never start a call that already has a result or whose thread has terminated, and look for a result before each step that can't be undone. For a subagent's call, a copy of the error result usually reaches the primary thread's stream, at times before the call's own event.